**How to move from stand-in tools to a real test runner in a Claude async tool loop**

Anthropic's Python tutorial for async tools calls the Messages API directly with `claude-opus-5-6`, because the SDK's tool runner doesn't support async tools. Its slow `run_tests` tool is a stand-in that sleeps for 10 seconds. The loop answers the call with a running result and sends the summary afterward as a late result.

1. **Get the stand-in working.** If the output reads `Claude stopped early: max_tokens`, raise the value in this request and rerun. For a 400 error, look the message up among the async tool errors.

   ```python
   response = client.messages.create(
       model="claude-opus-5-6",
       max_tokens=1024,
       tools=tools,
       messages=messages,
   )
   ```

2. **Revisit the time limits.** The tutorial chose `MAX_WAIT_SECONDS = 600` for a single call to the `wait` tool and `MAX_IDLE_SECONDS = 1800` for waiting after Claude ends its turn. Both are yours to adjust. If your slowest suite takes 40 minutes, the idle limit needs to be above 2400 seconds.

3. **Distrust the log.** A real test log may include text that comes from outside your control, so handle it as untrusted. If you add a tool that deploys or makes a payment, follow the guidance on handling async tool output safely.

4. **Add progress updates only with the supporting changes.** A progress update reports new output from an unfinished call, and the tutorial sends none. Its code for waiting and collecting results covers finished calls only, so extend it to pick up new output. Next, revise the helper that adds results to the history so it can separate a call's first running result from a later update. Both carry the same `status`, so that field won't tell them apart. If the helper leaves an update out, hold on to its output and don't send a request.